**Usually five reports to analyze, occasionally four hundred. One agent for both?**

*My Claude Managed Agents analyst delegates to copies of itself. What handles the big days?*

A dynamic workflow run does. For work with very many pieces, such as hundreds of documents, a run performs better than a roster, the list of subagents a coordinator can call. Any agent whose work divides into independent pieces should have workflows enabled alongside its roster, plus a `system` prompt line saying when to start a run. In the Python SDK (beta), pass these to `client.beta.agents.create`:

```python
system="... When a request needs dozens of sources read, start a workflow run that reads them in parallel and combines the findings.",
multiagent={"type": "multiagent_20261001",
            "subagents": {"type": "enabled", "predefined_agents": [{"type": "self"}]},
            "workflows": {"type": "enabled"}},
```